A gardening-advice app's agent once saved a note saying that a user grows tomatoes on a balcony. The user has since moved to a house with raised beds, and the developer wants a "remove this note" button so later conversations stop drawing on it.

The note is a memory in a memory store, the beta Claude Managed Agents feature that carries information across sessions, and the API can remove it directly. The Python SDK call takes the memory's ID first and the store's ID as a keyword argument; here `mem` is the note and `store` holds it:

```python
client.beta.memory_stores.memories.delete(
    mem.id,
    memory_store_id=store.id,
)
```

Deleting removes the live memory. Its memory versions, the immutable records written at each change, belong to the store and are not deleted along with it.